**Q: Claude Code has settings files in like three places, plus CLI flags. Which one wins?**

Claude Code reads configuration from five levels. From highest priority to lowest:

1. Managed settings, either server-managed or endpoint-managed, which apply enterprise-wide
2. Command-line arguments, for the session
3. `.claude/settings.local.json`, your personal settings for a project
4. `.claude/settings.json`, the project settings shared with the team in Git
5. `~/.claude/settings.json`, your global user settings

So a command-line argument outranks all three developer and team files, and your personal project file outranks the shared one. Managed settings, controlled by an Owner or Primary Owner or by the IT/MDM team, sit on top and cannot be overridden by user or project settings.